**We're migrating stored Claude conversations to a different account, maybe a different cloud too. Should we clean out the thinking first?**

Leave it in. Under preserved thinking, the feature that determines which returned thinking blocks Claude can use, moving to another account or cloud platform works like a model switch: keep sending the full history. Blocks from some models, such as Claude Opus 5.6, work only in the producing account or a linked one. Elsewhere the API drops them without billing them or failing the request.

Watch for one error if you use Claude Code or the Claude Agent SDK. In those tools, a conversation from another organization can get a 403 error.